**What's the correct way to get Claude going again after "I got disconnected partway through" in Slack? New thread?**

Stay in the same thread and read the rest of the message first. Claude Tag posts it when the machine running the thread's session stops mid-turn, and it tells you which path applies:

- If it says how long to wait, wait that long. Mention `@Claude` in the thread if Claude hasn't posted by then.
- If it asks you to mention Claude, mention `@Claude` in the thread.
- If it says there's no need to mention Claude, wait for Claude to post.

After your mention, Claude runs the interrupted step again. Check the files and drafts from before the disconnect, and ask Claude to redo anything that's missing.